A developer who works with two Claude Platform on AWS organizations moves between them by signing out of the Claude Console and coming back in through the AWS Console. On the way back, the IAM role to use is the one belonging to the second organization's AWS account. This round trip is required because organization switching is a feature that the Claude Console does not support for Claude Platform on AWS.